The head of IT at an architecture practice has twenty minutes before a call and wants a quick sort of the skills attached to Claude in the firm's Slack channels: the ones to keep, the ones to question and the ones to drop.

Claude Tag analytics has a Skills view, released in beta on October 26, 2026, that includes a table called Skill health. The table lists runs for each skill and uses three statuses: Active, Rarely used and Unused. Those statuses map onto his three piles. He can leave the Active skills alone, raise the Rarely used ones with the teams that attached them, and consider taking off the Unused ones, with the run counts in the same table to back each decision.